**Fixing noisy, sprawling, or uncheckable diligence output**

An issues list full of noise calls for telling Claude to sort the data room by document type before extracting, which confines extraction to material contracts. An index that covers everything but guides no action calls for naming the provisions that a deal triggers: change-of-control, assignment, and consent. Findings that the deal team can't check call for a required citation on each entry. These three instructions are the design behind the Claude Cowork data room diligence prompt.